**Q: Do subagent results include the output token details, or only the basic usage?**

They include the details from version 0.3.228 of the Claude Agent SDK for TypeScript. That release started carrying `usage.output_tokens_details` through in Agent tool results, whose type is `AgentOutput`.

If you read the result of an Agent tool call and want more than the basic usage figures, look at `usage.output_tokens_details` on the `AgentOutput`. Before 0.3.228 the field was not carried through to these results, so if it is missing in your application, the installed SDK version is the first thing to check.